Three changes to the Claude apps arrived together on May 1, 2025. Every Claude user on a paid plan, anywhere in the world, got web search. Research, Claude's capability for investigating a request and producing a report, gained an advanced mode. The third was a new way for people to link their own apps and tools to Claude, which Anthropic named Integrations.